"Virtual Agent Campaign Web and Mobile Wrapper", a use case in the partner-built Zoom plugin for Claude, brings a Zoom Virtual Agent web campaign to mobile in the third and fourth steps of its typical flow. The same campaign URL is embedded in Android/iOS WebView containers. After that, bridge handlers are injected for exit, common commands and `support_handoff`, which fits teams that need native app callbacks for exit or support handoff while keeping the web bot logic.